**Organization invites in the Anthropic Go SDK**

The Anthropic Go SDK (anthropic-sdk-go) handles organization invites through a beta service, `client.Beta.Organization.Invites`. The service has four methods, `New`, `Get`, `List` and `Delete`, and each one maps to a path under `/v1/organizations/invites`.

Two methods work on the collection path itself. `New` sends POST /v1/organizations/invites with an `anthropic.BetaOrganizationInviteNewParams` body and creates an invite. `List` sends GET to the same path with an `anthropic.BetaOrganizationInviteListParams` query.

The other two methods address a single invite at /v1/organizations/invites/{invite_id}. `Get` retrieves the invite with GET, and `Delete` removes it with DELETE. Neither accepts a params struct, so the context and the invite ID string are the only arguments.

```go
// body and query are params values prepared by the caller
created, err := client.Beta.Organization.Invites.New(ctx, body)
invite, err := client.Beta.Organization.Invites.Get(ctx, inviteID)
page, err := client.Beta.Organization.Invites.List(ctx, query)
deleted, err := client.Beta.Organization.Invites.Delete(ctx, inviteID)
```

The return types fall into three groups. `created` and `invite` are both `*anthropic.BetaOrganizationInvite`, because `New` and `Get` share the result `(*anthropic.BetaOrganizationInvite, error)`. `deleted` has its own type, `*anthropic.BetaOrganizationInviteDeleteResponse`. `page` is a `*pagination.Page[anthropic.BetaOrganizationInvite]`.

That last type differs from several neighboring beta organization services. The `List` methods of `ServiceAccounts`, `ServiceAccounts.Workspaces` and `ExternalStorage` return `*pagination.PageCursor`, while the invite list returns `*pagination.Page`. A variable or function signature written for one of those lists does not fit the invite list.